Four ACME products come with options: a mattress by size, a pillowcase set by size and color, a tinted moisturizer by shade, and a weighted blanket by weight. Their variants are written compactly in the catalog, with `demo_common` deriving the remainder per `docs/backends.md`. Storefront fixtures are `catalog.json`, `users.json`, `orders.json`, `policies.json` and `memory-seed.json`; portal fixtures are `merchant_metrics.json`, `merchant_inventory.json`, `merchant_campaigns.json` and `merchant_messages.json`. All nine sit in `data/` of the retail example in Anthropic's anthropics/commerce-agents repository.